Two attachments in a claude.ai project can share the same timestamp, and the Compliance API for Claude Enterprise resolves their order by `id` after sorting on ascending `created_at`. The project list itself also runs from earliest creation date to latest. Code that treats the last attachment returned as the newest one will be wrong for some projects, however: when a project belongs to the new projects experience (where Claude works in remote sessions), List project attachments orders its entries by file path instead.